Was a modifier-59 pair clinically distinct? Can case mix account for a utilization outlier? Does a secondary diagnosis meet the local coverage determination (LCD)? Rule engines cannot settle questions like these, so Anthropic's Claude for Healthcare fraud-detection skill hands them to Claude, one finding at a time. This applies to the gray-area detectors among its 22: unbundling (D2), medical-necessity (D4), outlier (D7) and global-period (D13). The pipeline step where the LLM judge works is named Adjudicate.